Judging a project's impact requires knowing what its field rewards. PubMed searches can show which framework the user's high-impact papers used, how they scored on its axes and why they succeeded; how similar approaches or systems were evaluated, what impact they had and how they were framed; and whether the field commonly publishes basic science, values technology development and has a level it treats as "good enough." Claude is given these three searches in Phase 8 (Literature Benchmarking) of Optimization Function Selection, in the scientific-problem-selection skill of Anthropic's bio-research plugin.